A label like "Quarterly Financial Analysis" cannot be the `name` in `SKILL.md`, which allows only lowercase letters, numbers and hyphens. Creating a custom Agent Skill on Claude Platform offers a separate optional field for an explicit value of up to 255 characters, which need not be unique in the workspace. If nothing is given, its value comes from the `SKILL.md` `name`. The field is `display_name`.